**Q: Why does the merger-model skill bother with purchase price allocation, and which EPS figure does it present?**

Purchase price allocation is included because goodwill and intangible amortization matter for GAAP earnings per share (EPS). That is the reason given in the notes of the merger-model skill, which belongs to the investment-banking plugin in Anthropic's anthropics/financial-services repository. On presentation, the skill tells Claude to "always show both GAAP and adjusted (cash) EPS where relevant", so a reader sees the two measures and not just one. Intangible amortization, after tax, also appears as its own line in the skill's pro forma EPS table.